`BetaPluginInstallationSetting` is the object returned by the Set Plugin Installation Setting endpoint of the Claude Plugins API, which Claude Enterprise organizations can use. It represents the installation setting that an organization-owned Plugin holds for one target, meaning the whole organization or one RBAC Group. The object has no ID of its own. It is addressed by the Plugin's ID together with the target.